**Q: My impression is that the listener-creator skill in Anthropic's Email Agent Demo is only for alerts, like "tell me when my boss writes." Is that all it covers?**

No, alerts are one of five kinds of request. The listener-creator skill, which writes TypeScript listeners that react to email events, is meant for when a user wants to:

- get notifications about specific emails ("notify me when boss sends urgent emails")
- handle certain emails automatically ("auto-archive newsletters")
- monitor for patterns ("watch for package tracking emails")
- set up scheduled actions ("daily email summary at 9am")
- create custom email workflows

So a request to archive newsletters without any alert fits the skill, and so does a morning summary, although time-based listeners require scheduler setup.